**`session.status_running`, `session.status_rescheduled` and `session.error`**

In Claude Managed Agents, `session.status_running` says that the session has started running and the agent is actively doing work. `session.status_rescheduled` says that the session is scheduling, or rescheduling, after a retryable error and is ready to be picked up by the orchestration system. `session.error` says that an error occurred during processing. All three are received events in the `session.*` namespace.